**I uploaded a file with the Python SDK and have its ID. I've been looking for somewhere on the agent to attach it. Where does it go in Claude Managed Agents?**

Attach it when you create the session. In the Anthropic Python SDK, the beta call `client.beta.sessions.create` takes a `resources` list next to `agent` and `environment_id`. A file entry gives the type, the uploaded file's ID and the path at which to mount it:

```python
session = client.beta.sessions.create(
    agent={"type": "agent", "id": agent.id, "version": agent.version},
    environment_id=environment.id,
    async_tools={"type": "enabled"},
    resources=[{"type": "file", "file_id": file.id, "mount_path": "/data.csv"}],
)
```

In this code, `agent` and `environment` are objects you created earlier, and `file` is the result of `client.beta.files.upload`. The agent is persistent and reusable, so a different session can name the same agent and mount a different file.